# How to restyle diffs in Claude Code

Claude Code shows file edits and reviews as diffs, and a custom theme controls their colors through six tokens. These steps build a theme file that sets all six, plus the panel background.

1. Create `~/.claude/themes/review.json` and choose a built-in preset for `base`.
2. Set the line backgrounds: `diffAdded` for added lines and `diffRemoved` for removed lines.
3. Set the word-level highlights. `diffAddedWord` marks words inside an added line, and `diffRemovedWord` does so inside a removed line.
4. Cover rejected edits. After you reject an edit, Claude Code shows a dimmed diff whose added and removed lines use `diffAddedDimmed` and `diffRemovedDimmed`.
5. If you use fullscreen rendering mode, set `composerSidebarBackground`, which fills the panel beside the conversation, such as the diff panel or a mod's pane.

```json
{
  "name": "Review",
  "base": "dark",
  "overrides": {
    "diffAdded": "#064e3b",
    "diffRemoved": "#701a1a",
    "diffAddedWord": "#047857",
    "diffRemovedWord": "#b91c1c",
    "diffAddedDimmed": "#1f2d28",
    "diffRemovedDimmed": "#2d1f1f",
    "composerSidebarBackground": "#111827"
  }
}
```

6. Select Review in `/theme`. Later edits to the file apply to a running session without a restart. If this is your first theme file and it isn't listed, restart Claude Code once.

The token from step 5 is one of three that only the fullscreen renderer uses, so the default renderer shows no change from it. The other two are `selectionBg`, behind text you select with the mouse, and `userMessageBackgroundHover`, behind a message while it is hovered or expanded.